**Advisor tool model requirements for Claude Fable 5.2 executors**

The advisor tool, which is in beta, pairs an executor model with an advisor model that must be at least as capable. For a Claude Fable 5.2 or Claude Mythos 5.2 executor, the accepted advisors are `claude-fable-5-2` and `claude-mythos-5-2`. Any other advisor, Claude Fable 5.1 and Claude Mythos 5.1 included, returns a 400 `invalid_request_error`. Claude Managed Agents applies the same requirements: when changing an agent's model to one of these, set its advisor's `model` to one of the two IDs as well.